# Choosing a Permission Mode in Claude Code

A permission mode sets how much Claude Code does before it has to ask you. The modes include Manual, Accept edits, Plan mode and Auto mode. The mode that a new session opens in is not fixed; it depends on your Claude Code version and your settings.

| What you want | Mode | What happens |
|---|---|---|
| To approve each change yourself | Manual | Claude requests explicit permission before editing a file or running a shell command. |
| To stop approving file changes | Accept edits | File edits go ahead unprompted, as do common filesystem commands like `mkdir`, `mv` and `rm`. Other commands need approval. |
| To see an approach before work starts | Plan mode | Claude reads files and runs shell commands to explore, leaves source files unedited, and compiles a plan of action. |
| To avoid routine prompts | Auto mode | Claude proceeds while a background classifier checks most actions. |

Three details often decide the choice.

**Accept edits covers more than edits.** Because `rm` and `mv` are among the commands that run without asking, files can be deleted or moved with no prompt.

**Plan mode still runs commands.** It uses the shell for exploration; what it holds back from is editing your source files.

**Auto mode checks most actions, not all of them.** Its classifier is targeted at blocking actions that are irreversible, destructive, or aimed outside your environment. After a block, Claude usually looks for a safer approach or asks you for the go-ahead.